**Authenticating Managed Agents events on Google Cloud**

When events are posted to a Claude Managed Agents session on Google Cloud (Anthropic managed), the example request to the beta Send Events endpoint proves identity with a Google access token where the Claude API version would pass an Anthropic API key. The token fills the `Authorization` header and is produced by `gcloud auth application-default print-access-token`.

```bash
curl https://claude.googleapis.com/v1/projects/$ANTHROPIC_GOOGLE_CLOUD_PROJECT/locations/global/workspaces/$ANTHROPIC_GOOGLE_CLOUD_WORKSPACE_ID/invoke/v1/sessions/$SESSION_ID/events \
    -H 'Content-Type: application/json' \
    -H 'anthropic-version: 2026-10-21' \
    -H 'anthropic-beta: managed-agents-2026-04-01' \
    -H "Authorization: Bearer $(gcloud auth application-default print-access-token)" \
    -d '{"events": [{"content": [{"text": "Where is my order #1234?", "type": "text"}], "type": "user.message"}]}'
```